# PeekMessage and GetMessage compared for Zoom Windows SDK apps

The Zoom Windows SDK delivers its callbacks through the Windows message pump, the loop in which an application takes messages off its queue and dispatches them. The Windows message loop troubleshooting guide in the Zoom plugin (`partner-built/zoom-plugin` in the anthropics/knowledge-work-plugins repository, under the meeting-sdk skill) compares the two functions that can drive that loop.

| Feature | `PeekMessage` | `GetMessage` |
|---|---|---|
| Blocking | No | Yes |
| With an empty queue | Returns immediately | Waits |
| Good for | Timeouts, conditions | Main message loop |
| CPU usage | Can spin (add sleep) | Efficient |
| Flexibility | High | Low |

`PeekMessage` suits three situations, according to the guide: waiting for an SDK callback under a timeout, checking other conditions during the wait, and mixing message handling with other work. Because it comes back at once when nothing is queued, a loop around it can spin the CPU, and a sleep should be added. `GetMessage` is the guide's choice for the main application message loop, for efficient CPU use, and as the standard Windows application pattern, at the price of flexibility.

The guide's complete example has other work to do in its main loop, and it uses the non-blocking call there. It sets the exit flag and breaks on `WM_QUIT`, and pauses 100 milliseconds on each pass:

```cpp
while (!g_exit) {
    MSG msg;
    while (PeekMessage(&msg, NULL, 0, 0, PM_REMOVE)) {
        if (msg.message == WM_QUIT) {
            g_exit = true;
            break;
        }
        TranslateMessage(&msg);
        DispatchMessage(&msg);
    }

    // Do other work
    std::this_thread::sleep_for(std::chrono::milliseconds(100));
}
```